A mobile game studio runs its backend in a Google Cloud project and uses Claude for character dialogue. The infrastructure lead wants the Claude side described in Terraform and needs to know which settings he must collect first.

For Claude Models on Google Cloud (Anthropic managed), the Anthropic Terraform provider takes a block with three arguments, and every one is required:

```hcl
provider "anthropic" {
  platform             = "google_cloud"
  google_cloud_project = "my-project-id"
  workspace_id         = "wrkspc_01AbCdEf23GhIj"
}
```

`platform = "google_cloud"` selects the platform, `google_cloud_project` carries the Google Cloud project ID, and `workspace_id` identifies the workspace. He therefore gathers two values: the project ID and a workspace ID, which can be the Default Workspace's. For credentials, the provider uses Application Default Credentials, and the account behind them needs an IAM role on the project.